A platform engineer is tired of writing checks for replies that stop partway. He wants the client to pick them up unattended. His middleware also stamps the current time into the system prompt of every outgoing request.

In the Anthropic Go SDK, setting `betaresumption.WithResumes` or `ResumeIf` on the client makes a message thread (beta, a conversation kept on the server) resume a turn that stopped early by itself. Resumption belongs to the `resumption-2026-10-08` beta with `Resumption` enabled.

His timestamp is a problem. Middleware runs again on each resume, so the stamp in `System` would differ between the original request and the resume. The API rejects most body edits that differ per request, so he removes the timestamp edit from that middleware.